Workspaces had four stated uses when Anthropic added them to the Developer Console on September 10, 2024. A developer could set custom spend limits or rate limits, group API keys, track usage by project, and control access with user roles. Anthropic also published a Workspaces blog post with more detail on this Developer Console feature for the Claude API.